Dashes at the start of each line looked natural to a developer configuring the private tool servers for a language school's lesson-booking agent. The proxy container now quits at startup with:

```
cannot unmarshal !!seq into map[string]string
```

The proxy belongs to an MCP tunnel stack on Claude Platform (research preview), and its `routes` setting says which upstream servers requests go to. The dashes turned `routes` into a YAML list, a sequence, while the proxy expects a map from a name to an address. The required shape is:

```yaml
routes: { name: http://host:port }
```

The same map can be spread over several lines with one `name: address` pair each and no dashes:

```yaml
routes:
  mcp: http://your-mcp-server:8080
```

Once the list is rewritten as a map, the developer starts the proxy again.